China real-name authentication in the Zoom Meeting SDK is reached by calling `GetMeetingRealNameAuthController()`, which returns `IZoomRealNameAuthMeetingHelper`. Immersive view and scenes are reached by calling `GetMeetingImmersiveController()`, which returns `ICustomImmersiveController`; that controller also leads one step further down the object tree to a Level 3 helper. Neither feature is cross-platform: the singleton hierarchy guide in the Zoom plugin of anthropics/knowledge-work-plugins places them among the Windows-only controllers.